**The life of an access token in the `ant` CLI**

An access token from `ant`, the Claude API's command-line tool, passes through three stages: it is issued, handed out, and replaced.

*Issue.* `ant auth login` requests a set of OAuth scopes, which `--scope` can specify, and the profile (the stored login) keeps that set. Every token the profile mints carries it, and `ant auth status` reports what the active one holds. Rewriting the `scope` key with `ant profile set` alters the configuration only; tokens reflect the edit after the next `ant auth login`.

*Hand-off.* `ant auth print-credentials` passes the active credential to a subprocess or a raw-HTTP script. The flag determines the shape of the output:

| Flag | Output |
|---|---|
| `--access-token` | the bare access token |
| `--env` | variable lines in .env format |
| none | the entire credentials JSON |

Only the first belongs in a header:

```sh
-H "Authorization: Bearer $(ant auth print-credentials --access-token)"
```

Without the flag, the command substitution puts the whole JSON where the token should be, and the request ends in an empty response or an HTTP/2 protocol error.

*Replacement.* The token is short-lived. Once it has been copied into an environment variable, nothing refreshes that copy. `print-credentials` does refresh the token when that is needed, so a long-running script calls it again before the token it holds expires and uses the new value.